An install named `tunnel-east` needs an edited copy of the Helm certificate authority (CA) fingerprint command for a Claude Enterprise MCP tunnel (release 3.0.0 or later, no server certificate of your own). The install name goes in two places, the namespace and the secret name:

```bash
kubectl -n tunnel-east get secret tunnel-east -o jsonpath='{.data.ca\.crt}' | base64 -d |
  openssl x509 -noout -fingerprint -sha256 | cut -d= -f2 | tr -d : | tr A-F a-f
```

In the unedited command, both positions hold `mcp-tunnel`, as `-n mcp-tunnel` and `get secret mcp-tunnel`.